**Q: Where in a long prompt should my key instructions go?**

At the beginning and at the end. Large language models are subject to context degradation, in which added context can make answers worse because information in the middle of a long context is more likely to be missed. The edges of the context window get more weight than the middle does. So when you prompt Claude, open with your most important instructions and close with them too. Don't rely on the model to give equal weight to everything in between. An instruction that appears only once, halfway through a long block of pasted material, is sitting in the weakest position available.